**To get rid of `delete_repository`, do I really have to list every other GitHub tool as enabled?**

No, one entry does it. In Claude Managed Agents (beta), all tools of a Model Context Protocol (MCP) server start out enabled, so you only name the exception. On the `mcp_toolset`, omit `default_config` and mark that tool `enabled: false` in `configs`:

```json
{
  "type": "mcp_toolset",
  "mcp_server_name": "github",
  "configs": [{ "name": "delete_repository", "enabled": false }]
}
```

The rest of the server's tools remain available. Listing each wanted tool is needed only with the opposite approach, where `default_config.enabled` is `false`.